**Our admin set up a bunch of tools for Claude in our team's Slack channel. I figured I'd get the same ones when I DM Claude directly. Am I wrong?**

Yes, channels and one-to-one DMs work differently in Claude Tag. A channel session uses the Claude Tag connectors that apply to its channel. Those connectors are services that an Owner or a Claude Tag admin added, with credentials that belong to Claude's agent identity rather than to any user.

A one-to-one DM with Claude uses your own account instead. The tools that apply there are your personal connectors, the ones you added to your claude.ai account. For work that needs the team's connectors, ask Claude in a channel where they apply.